# Timeline: a ten-minute tunnel test across two hosts

Kenji runs a Claude Enterprise MCP tunnel on two Linux hosts with Docker Compose. His procedure doesn't name a particular install to test, so both hosts must show a result. Amara, a member of the organization, works in claude.ai. Kenji watches the `request completed` lines from `mcp-proxy`, the tunnel stack's proxy, and reads `status`, the MCP server's response, on lines for the connector's hostname.

**14:00.** Amara opens her connector settings in claude.ai, finds the tunnel's connector, and clicks **Connect** to sign in. She has to do this before she can test anything.

**14:02.** Amara asks Claude to use one of the connector's tools. Within 2 minutes, Kenji checks both logs. Host 1 has a `200` timed at 14:02, which shows a working tunnel. A `202` at that time would have meant the same.

**14:04.** Host 2 has logged nothing new. With several hosts or clusters, the rule is to read each log and repeat the call until each shows a new line, so Kenji asks Amara for another call.

**14:07.** After two more calls, host 2 logs a `202` that matches the time of Amara's latest request. Both hosts now have a passing line.

**14:10.** Kenji notes the outcome that would have changed his plan. Had a call left no `request completed` line on either host, he would have treated the gap like an unexpected status and set out to find where the request failed.